**Q: Full field list for the PAR body in Claude Linked billing?**

The pushed authorization request to `https://auth.claude.com/v1/oauth/par` carries twelve fields in the Linked billing beta. This Python dictionary shows them:

```python
body = {
    "response_type": "code",
    "client_id": CLIENT_ID,
    "redirect_uri": "https://app.example.com/claude/billing/callback",
    "scope": "billing:attribution",
    "connection_type": "organization_shared",
    "connection_auth_target": "platform",
    "user_profile_id": user_profile_id,
    "state": state,
    "code_challenge": code_challenge,
    "code_challenge_method": "S256",
    "client_assertion_type": "urn:ietf:params:oauth:client-assertion-type:jwt-bearer",
    "client_assertion": client_assertion,
}
```

Replace `redirect_uri` with the one registered for your app, and set `CLIENT_ID` to your app's client ID. `user_profile_id` identifies the profile that stands for the customer. `code_challenge` is made from your PKCE code verifier, and `client_assertion` is a JWT from your identity provider for your app's **Expected audience**.